The administrator of a language-learning app reads a flag on her lesson-planning agent, goes through the whole session, and concludes that the agent did nothing wrong. She has no fix to apply and wants to mark the flag as an error.

In Claude Managed Agents, a mistaken flag from risk detection can be dismissed. The agent's findings are grouped by session, and the control sits on the session's row: open the menu (⋯) and click **Dismiss session**.

A dismissal can't be undone, so the evidence is worth checking beforehand. In the expanded finding, **From the transcript** shows the evidence, and opening an excerpt and clicking **Open session** brings up the entire session.